The 2026 State of AI Agents Report on claude.com shows two AI agent deployment challenges moving in opposite directions as company size grows. Security or compliance concerns rose with size: 36% of startups and SMBs (small and mid-sized businesses), 40% of mid-market companies and 44% of enterprises cited them. Cost of implementation fell with size, from 48% of startups and SMBs to 43% of mid-market companies and 40% of enterprises. The question covered challenges encountered so far or anticipated.